**Claude apps gateway log says `id_token missing email claim`. What do I change on the identity provider?**

Configure the identity provider (IdP) to emit `email` in the id_token, which it isn't doing by default. The step depends on the product:

- **Okta:** add `email` to a custom authorization server's ID-token claims.
- **Microsoft Entra ID:** add `email` as an optional claim on the app registration.
- **PingFederate:** enable an OpenID Connect Policy that emits `email`.

Some IdPs serve `email` from the userinfo endpoint but won't include it in the id_token; the Okta org authorization server is one. For those, change the Claude apps gateway's configuration and set `oidc.userinfo_fallback: true`.